**Decision guide: dictation, voice mode, or a Claude Code voice call**

The Claude products offer several ways to use speech. The right one depends on whether you want a spoken answer and where you're working.

**You want to speak a prompt instead of typing it.** Use dictation. It converts your speech to text so that you can enter prompts by talking.

**You want Claude to talk back.** Use voice mode, a full two-way conversation: you speak, and Claude replies aloud. In the new Claude experience it works in any conversation, including one where Claude is working on a task.

**You're in Claude Cowork.** Dictation is the option there. Voice mode isn't available in Claude Cowork.

**You want a document, presentation, or spreadsheet made or updated while you keep talking.** Give Claude a task in voice mode. This needs a Pro, Max, Ultra, or Team plan and works on the web, Claude Desktop, Claude Mobile, and CarPlay. On Free or Enterprise plans, or in Claude for Apple Watch, voice tasks aren't offered.

**You're working in a Claude Code session.** Start a voice call. Claude answers out loud and passes your requests along to the session. Voice calls are in beta on Pro, Max, Ultra, and Team plans, and they run on the web, in Claude Desktop, and on Claude Mobile for iOS and Android. A call doesn't remove the need for a screen, because permission prompts and plan approvals still show up there for you to answer.